Users of Anthropic's Commercial Counsel plugin see how a contract was routed to review skills in one of two ways. In the first, Claude is instructed to state the agreement type, list how each identified document will be handled, wait for a reply and follow any correction before going on. In the second, Claude goes ahead silently and records the routing decision at the top of the memo, keeping it visible. The `/commercial-legal:review` skill uses the first mode when `confirm_routing` is `true` and the second when it is `false`.